About 15 minutes is the time to set aside for lesson 2 of 11 in "Model Context Protocol: Advanced Topics", a Claude Academy course on the Model Context Protocol (MCP). A learner reaches it after finishing the opening lesson, "Sampling", and moves on from it to the lesson about log and progress notifications. The name of this second lesson is "Sampling walkthrough".